**`$.state` and `$.store` across module reloads**

`$.state` and `$.store` are where a Claude Code mod (a plugin that extends Claude Code through hooks) keeps a value that has to outlast a module reload. Module-level variables can't do this job, because each reload re-initializes them. Note a separate limit on `$.state`: the commands `/clear`, `/resume`, and `/branch` reset it to its defaults, so surviving a reload doesn't mean surviving those commands.